Clients of an MCP server may want to know whether a given tool interacts with external entities. A tool annotation, which is a hint that the server provides about a tool's behavior, answers this with a boolean that is true by default. Because such hints guarantee nothing about security, clients should avoid making security-critical decisions from them alone. Anthropic's mcp-builder skill, part of the `anthropics/skills` repository, lists this annotation in its best practices reference as `openWorldHint`.